**Q: I hear the Bio-Research plugin has a one-function totalVI pipeline. I normalize my RNA and protein matrices first and then pass them in, yes?**

No, both inputs should be raw counts. The totalVI reference in the scvi-tools skill of Anthropic's Bio-Research plugin defines `analyze_citeseq(adata_rna, adata_protein, batch_key=None, n_top_genes=4000, n_latent=20)`, a complete CITE-seq pipeline that takes an RNA AnnData and a protein AnnData, each holding raw counts. `batch_key` is an optional batch column in `obs`, `n_top_genes` is the number of highly variable genes, and `n_latent` is the number of latent dimensions. It returns a tuple of the processed AnnData and the trained totalVI model:

```python
adata, model = analyze_citeseq(
    adata_rna,
    adata_protein,
    batch_key="batch"
)
```